Ravi looks after an older inventory application for a chain of garden centres. The project's compiler is pinned to TypeScript 4.4, and nobody has touched that setting in a long while. A new request has arrived to generate product descriptions with Claude through AWS Bedrock, and he wants to know whether the compiler must change before he adds a library.

It must, if he wants a supported setup. The Anthropic SDK for AWS Bedrock, published as `@anthropic-ai/bedrock-sdk`, supports TypeScript 4.5 or later, and 4.4 falls below that minimum. Ravi upgrades the project to TypeScript 4.5 or any newer version and then installs the library:

```sh
npm install @anthropic-ai/bedrock-sdk
```

The TypeScript version is a separate requirement from the runtime. Since the application runs on Node.js, he also checks that it is on Node.js 18 LTS or later, in a version that has not reached end of life.